**Worried about a lockout: if we force a fresh settings fetch and someone's login expires, how would they ever sign back in to Claude Code?**

They run `claude auth login`. The `claude auth` subcommands are exempt from the `forceRemoteSettingsRefresh` check, which otherwise makes the CLI exit when it can't freshly fetch server-managed settings (the Team and Enterprise configuration delivered from Anthropic's servers). Those subcommands are also exempt from the startup exit that clients signed in through a Claude apps gateway hit after a failed fetch. The exemption exists so that users can re-authenticate when expired credentials are what caused the settings fetch to fail.

```bash
claude auth login
```